A sales rep who needs a personalized pitch deck, a deal room or a business case would ordinarily wait for marketing or design to make it. One alternative is to describe the asset and have AI agents build it in the company's own brand. That is the product offered by Mutiny, a North American software startup that builds its agents on the Claude Platform and serves go-to-market (GTM) teams working to generate pipeline and close deals.